Rosa runs a small bakery and needs a one-page flyer for a new catering menu. She can't decide whether it should feel rustic or modern, so she keeps requesting one version, disliking it, and starting over with another guess.

Claude Design handles this better with a single request. It is the Claude feature that builds designs, prototypes and one-pagers on a canvas beside the conversation, and it is available on Free, Pro, Max, Ultra, Team and Enterprise plans. When the direction is unclear, the recommended move is to ask Claude for 2–3 variations, because comparing alternatives is much faster than guessing.

Rosa can type, "Show me three options for this flyer: one rustic, one modern, and one playful." After she picks a favorite, she refines it through chat, inline comments or direct edits on the canvas.